**Can internal docs stay uncited while web search is on?**

*My Claude API agent reads internal wiki passages sent as `search_result` blocks, all with citations off, which I understood to be a valid uniform setting. Next sprint it also gets the web search tool. Can the wiki blocks stay as they are?*

No. All-disabled is valid only while the web search tool is absent. When web search is enabled in the same request, citations must be enabled on all `search_result` blocks. Because disabled is the default, leaving the field out doesn't satisfy the rule either; set it explicitly on each block:

```json
{
  "type": "search_result",
  "source": "https://docs.company.com/wiki/onboarding",
  "title": "Onboarding Wiki",
  "content": [{ "type": "text", "text": "..." }],
  "citations": { "enabled": true }
}
```

Blocks returned inside tool results need it just as much as those placed directly in user messages.